Skills are packages of instructions, code and resources that Claude loads for specific tasks, and the Claude Skills Cookbook lists four things they let Claude do. The first is creating professional documents in Excel, PowerPoint, PDF and Word formats. The second is performing complex data analysis and visualization. The third is applying company-specific workflows and branding, and the fourth is automating business processes with domain expertise.